**`new_tokens` on `RefreshOnHoldError`**

`new_tokens` is set on a `RefreshOnHoldError` when a token refresh succeeded but the results couldn't be written to the secret store, in Anthropic's Python sample for Claude Platform Linked billing (Claude Platform OAuth beta). It holds the tokens that still need storing. Before raising, the sample makes up to 5 write attempts, sleeping `2**attempt` seconds between them, and never repeats the refresh. `OSError` stands in for the store's own error type, `save_tokens` is the developer's write function, and `hold_error` builds the exception.

```python
for attempt in range(5):
    try:
        save_tokens(connection_id, tokens)
        return tokens.access_token, tokens.expires_at
    except OSError:  # your secret store's error type
        if attempt < 4:
            time.sleep(2**attempt)
error = hold_error(
    connection_id,
    "The refresh succeeded, but the new tokens could not be saved.",
)
error.new_tokens = tokens
raise error
```